**Staying strict when a classifier gives no answer**

If a classifier run ends without an answer, Claude Approvals falls back on the verdict written directly on the rule. For that reason the demanding requirement belongs on the rule, and a lighter one can be tied to the classifier's answer. Once a classifier such as `repo/change_risk` has answered well under `advisory`, where it decides nothing, move its name into the `if` of an `override`. A rule's own `if` can also name a classifier. Claude Approvals is a Team and Enterprise feature, currently in public beta.